Claude Cowork, which handles whole tasks across files and connected tools, can be started from either the Claude desktop app or claude.ai. The user opens one of them and signs in. If the home page has a Cowork tab, the user selects it. If there is no such tab, starting a new conversation is enough. The desktop app is the one to pick when the task involves files on the computer.